`client.get` and `client.post` reach endpoints outside the documented Claude API from an Anthropic TypeScript SDK client, and the client has methods for other HTTP verbs too. A call names the path first, followed by options such as `body` and `query`:

```typescript
await client.post("/some/path", {
  body: { some_prop: "foo" },
  query: { some_query_arg: "bar" }
});
```

Requests made this way respect the options set on the client, retries among them.